"Command not found," says the shell, right after a developer at a pet-food subscription service built Anthropic's command-line tool from source on the machine meant to run his agent's tools.

The tool is the `ant` CLI, which includes the prebuilt worker for Claude Managed Agents self-hosted sandboxes (beta). Installing it with `go install` requires Go 1.26.11 or later and places the binary in `$(go env GOPATH)/bin`. If that directory isn't on `PATH`, add it:

```bash
go install github.com/anthropics/anthropic-cli/v2/cmd/ant@latest
export PATH="$PATH:$(go env GOPATH)/bin"
ant --version
```

Two other routes exist if his Go version is too old. On macOS, `brew install anthropics/tap/ant` works. On macOS, Linux or WSL, the install script does:

```bash
curl -fsSL https://platform.claude.com/install/ant.sh | sh
```

Whichever method he picks, `ant --version` checks the installation.